A marketing coordinator mentions that she dropped the wrong draft into a Claude conversation, and the workspace administrator wants to check which file it was, keep a copy, and remove it.

For a file referenced in chat messages, Anthropic's Compliance API has three calls:

```
GET /v1/compliance/apps/chats/files/{claude_file_id}
GET /v1/compliance/apps/chats/files/{claude_file_id}/content
DELETE /v1/compliance/apps/chats/files/{claude_file_id}
```

The first retrieves the file's metadata without downloading its content, so the administrator can identify it. The sibling `/content` endpoint downloads the bytes, the file's binary content. The `DELETE` call permanently deletes that specific file, and this destructive operation cannot be undone. To keep a copy, the administrator downloads from `/content` before deleting, because the deletion cannot be reversed afterward.